**Code review: a script that uploads and tries a custom skill**

The script under review uses the Anthropic Python SDK 2.x to upload a custom skill (a directory of instructions that teaches Claude a team's workflow) and send it a prompt. The reference pattern is the one in the Claude Cookbook tutorial on custom Skills, published October 15, 2025.

```python
from anthropic.lib import files_from_dir

skill = client.skills.create(
    display_name="Financial Ratio Analyzer",
    files=files_from_dir(skill_path),
)

response = client.beta.messages.create(
    model="claude-sonnet-5-5",
    max_tokens=4096,
    container={"skills": [{"type": "custom", "skill_id": skill.id, "version": "latest"}]},
    messages=[{"role": "user", "content": test_prompt}],
)
```

**Keep the order of calls.** The script uploads first and then passes the returned ID in `container`, which is the two-step workflow for custom skills.

**Keep the upload free of beta headers.** The Skills API is GA in SDK 2.x, so `client.skills` calls such as create, list and delete need none.

**Add the code execution tool.** The reference test request sends the skill and the tool together, and this request has no `tools` parameter.

**Add the betas to the message call.** The reference passes three of them, for code execution, the Files API and Skills, and this request passes none.

With both additions, the second call matches the reference:

```python
response = client.beta.messages.create(
    model="claude-sonnet-5-5",
    max_tokens=4096,
    container={"skills": [{"type": "custom", "skill_id": skill.id, "version": "latest"}]},
    tools=[{"type": "code_execution_20250825", "name": "code_execution"}],
    messages=[{"role": "user", "content": test_prompt}],
    betas=[
        "code-execution-2025-08-25",
        "files-api-2025-04-14",
        "skills-2025-10-02",
    ],
)
```